A consultant inherits a client's error-triage automation that was adapted from an Anthropic sample before the sample changed homes. To see what the client customized, he needs the earlier code for comparison, but the folder in the cookbook repository now holds a relocation notice.

The code is the Sentry × Claude Managed Agents example, and its history is still reachable. The last version that lived in anthropics/claude-cookbooks is at commit `a97b9a2`, under `managed_agents/sentry`. He can browse it at this address, which uses the full commit hash:

```
https://github.com/anthropics/claude-cookbooks/tree/a97b9a2dc300635f0c26b5e05d0b54bbe0279ee5/managed_agents/sentry
```

That commit is the reference for the old layout. The current example lives in anthropics/claude-quickstarts at `managed-agents/sentry`, where `setup_agent.py`, `update_agent.py`, `agent_config.py` and the `COOKBOOK_MODEL` override are gone, so the new copy is a different baseline from the one his client started with.